In her first week on a company Enterprise plan, Mei tries to speed up Claude Code and reads: "Fast mode has been disabled by your organization." Her manager says that nobody remembers blocking anything.

Nobody had to. Fast mode, the `/fast` setting that gives quicker responses from supported models at a higher per-token cost, is disabled by default for Team and Enterprise organizations. An Owner must explicitly enable it, at **Organization settings > Claude Code** on claude.ai, before users can access it.

The same message has another possible cause. Managed settings, the configuration an organization deploys to Claude Code, also produce it when they contain:

```json
{"fastMode": false}
```

Mei asks an Owner whether fast mode has been enabled. If it has, she asks whether the deployed managed settings turn it off.